**My handler switches on `error_code` for every thread failure, yet some 400s slip past it. Is the field ever missing?**

Yes. In Message Threads (beta header `message-threads-2026-08-12`) on the Claude Messages API, some 400 responses have no `error_code` at all. Two examples are a continue request that omits `previous_message_id`, and a continue request that includes `system` or `tools`. Sending either of those two fields is rejected even when the value is `null`, so leave the keys out entirely.

A well-formed continue request sends only the new messages, with this `thread` value:

```json
"thread": {"type": "continue", "previous_message_id": "<previous response id>"}
```

Add a branch for 400s with no code, and check how the request was built when it fires.